**Q: I'm new to the Agent SDK, working in TypeScript. What happens if Claude asks multiple-choice questions and the user ignores the options and just types a sentence?**

That case has its own field. The `AskUserQuestion` tool returns an `AskUserQuestionOutput`, and its optional `response` string is set when the user typed a freeform reply instead of answering the structured questions.

The field also changes what Claude sees. When `response` is present, Claude receives "The user responded: …" in place of the per-question answer list. Code that inspects the result can branch on it:

```typescript
import type { AskUserQuestionOutput } from "@anthropic-ai/claude-agent-sdk/sdk-tools";

function describe(out: AskUserQuestionOutput) {
  return out.response !== undefined ? out.response : out.answers;
}
```